**Web tools off, file-based tools in, all skills attached**

A Claude API reviewer agent might need `web_search` and `web_fetch` disabled, extra tools loaded from JSON files, and every skill in the project. This frontmatter in `agents/reviewer.md` covers all three:

```yaml
tools:
  - type: agent_toolset_20260401
    configs:
      - name: web_search
        enabled: false
      - name: web_fetch
        enabled: false
  - ./tools/*.json
skills:
  - ../skills/*
```

A README sitting in `skills/` does no harm, since non-skill matches are skipped. An empty match does: if either wildcard finds nothing, the run fails with an error. Both wildcards are globs, resolved by `ant apply` in `ant` CLI 1.30.0 or later.